# Student handout and teacher guide in the k12-check-for-understanding skill: a comparison

Anthropic's GitHub repository `anthropics/k12-teacher-skills` contains the `k12-check-for-understanding` skill, which builds a 1–3 item formative check for a math standard. The skill's `references/output.md` file defines two HTML templates, one for students and one for the teacher. CFU in the page titles stands for check for understanding.

**What the two files share.** Both open with the same shell: `<!DOCTYPE html>`, `<html lang="en">`, and a head carrying `<meta charset="UTF-8">`, a viewport meta, a title and a `<style>` block.

**Where they differ.**

| | Student file | Teacher file |
|---|---|---|
| Title | `CFU: [Topic]` | `CFU: [Topic] — Teacher Guide` |
| Styles | Base plus student rules | Base plus teacher rules |
| Top of the page | Topic heading and a Name/Date line | Heading, meta block, Focus callout, then the "Progression & coherence context" callout |
| Each item | A `<div class="item">` with the item number, prompt, figure and choices, and nothing else | The item, followed by its "Correct answer & interpretation guide" |
| After the last item | Nothing further | A "What to look for across responses" box |

On the student side, the choices form a `<ul class="choices">` list lettered A to D. When an item calls for a constructed response, meaning the student writes an answer rather than picking one, a few `<div class="response-line"></div>` elements take the place of the list.

Only the teacher side reveals answers. Under each item it prints "✓ Correct answer:" and then a table with the columns Response, What it suggests and Suggested next step, with one row for every answer choice. The row for the correct answer records what the student can now do under the confirmed focus of the check and what would extend or advance that skill.